**Reaching saved searches on companies, people and investors**

Saved searches can be accessed from Claude for three kinds of entity. Companies are served by `get_saved_search_companies_results` and `get_saved_search_companies_net_new`. People have `get_saved_search_people_results` and `get_saved_search_people_net_new`. For investors, the tools are `get_saved_search_investors_results` and `get_saved_search_investors_net_new`. A seventh tool, `list_saved_searches`, completes the set. All of them belong to Harmonic, a listing in the Claude marketplace on claude.com.